`ZoomMtg.checkSystemRequirements()` is the Zoom Meeting SDK for Web method that checks browser compatibility before initializing. In the example from the Zoom Meeting SDK Web skill of the partner-built Zoom plugin, the result is logged, and then `requirements.browserInfo.isChrome` and `requirements.browserInfo.isFirefox` are inspected. If neither is true, an alert suggests one of those two browsers.

```javascript
const requirements = ZoomMtg.checkSystemRequirements();
console.log('Browser info:', JSON.stringify(requirements));

if (!requirements.browserInfo.isChrome && !requirements.browserInfo.isFirefox) {
  alert('For best experience, use Chrome or Firefox');
}
```